Seat labels in a theater's box-office assistant look like "B12", and the schema generated from the developer's `HoldSeat` Java class includes a `pattern` for them. Registering the class fails on the developer's own machine with an `IllegalArgumentException`.

The Anthropic Java SDK's `addTool()`, found on the beta `MessageCreateParams` builder, validates the JSON schema of each tool class (a function offered to Claude) locally. That check is close to the Claude API's supported subset of JSON Schema without being identical: it rejects `pattern` and `default`, for example. Passing `JsonSchemaLocalValidation.NO` as well leaves the check to the API for that one tool:

```java
import com.anthropic.core.JsonSchemaLocalValidation;
import com.anthropic.models.beta.messages.MessageCreateParams;
import com.anthropic.models.messages.Model;

MessageCreateParams.Builder createParamsBuilder = MessageCreateParams.builder()
    .model(Model.CLAUDE_OPUS_5_6)
    .maxTokens(2048)
    .addTool(HoldSeat.class, JsonSchemaLocalValidation.NO)
    .addUserMessage("Hold seat B12 for tonight.");
```

Other classes added without the flag keep the default local check.